A DevOps engineer is uploading a Google Cloud key file so that Claude can use it from Slack. His first draft drops the file's raw contents into the request body, and he has started escaping the quotes and line breaks by hand.

The Claude Tag API (beta, Claude Enterprise plan) expects the `key` field of a `gcp_service_account_key` credential, and the `private_key` field of an `oauth2_jwt_bearer` credential, as JSON strings. In a curl request to `/v1/organizations/claude_tag/bundles/$BUNDLE_ID/credentials` whose body is a shell heredoc (`-d @- <<EOF`), `jq` converts the file for him:

```bash
"auth": {
  "type": "gcp_service_account_key",
  "key": $(jq -Rs . key.json),
  "scope": "$SCOPE"
}
```

The `$(jq -Rs . key.json)` expression goes in without surrounding quotation marks, and the key file's text is sent as a single JSON string.